Group membership in the Model Context Protocol (MCP) project is not a requirement for taking part in the work of a working group or interest group, and one person may take part in as many groups as their time allows. Specification Enhancement Proposals (SEPs) carry a condition, though. A SEP needs prior discussion with the relevant working group, plus that group's agreement to sponsor it, before its pull request is marked ready for review.